If signing in to Claude for Government works and the portal is visible but Claude will not accept any messages, check whether you have a seat. Without one, the Usage tab reads "No seat tier assigned" in place of an allowance. The remedy is a seat assignment from your organization's owner. On the Account tab, this state appears in the Seat tier field as "No seat assigned".